**Three inputs that need a live CMMS connection**

Live asset records, open maintenance work orders and the current preventive maintenance (PM) plan are available to a machine diagnosis only through a live link to the plant's CMMS, its computerized maintenance management system. Take that link away and all three are gone. This is the stated loss for `breakdown-diagnosis`, the skill in Anthropic's Claude for Manufacturing plugin that works out why a machine has stopped, when it runs without Limble or any other CMMS connector.